An indie studio offers a dialogue-writing tool to game publishers. Its in-house identity provider signs tokens with `HS256` and a shared key, and `auth.claude.com` turns down every one that the tool presents as proof of identity.

The algorithm is the cause. Claude Platform OAuth, now in beta, calls this JWT a client assertion and accepts nine signing algorithms for it: `RS256`, `RS384`, `RS512`, `ES256`, `ES384`, `ES512`, `PS256`, `PS384` and `PS512`. Workload Identity Federation uses the same list. Anything outside it is rejected, and that includes the HMAC algorithms `HS256`, `HS384` and `HS512` as well as `none`, so moving to `HS512` would not help.

The studio's fix is to have its identity provider sign with a listed algorithm, such as `ES256`, using a key that the JWT header's `kid` names in the studio's JWKS.